Before committing to a design, the developer of a recipe-sharing app wants to see what screening user comments with Claude looks like in practice. She has read about the idea in general terms and has started sketching her own filter from nothing, but she would rather compare her plan with an existing example.

The Claude Cookbook has one. Its content moderation recipe shows an example content moderation implementation using Claude, and it is available at https://platform.claude.com/cookbook/misc-building-moderation-filter. Content moderation here means deciding which user-generated content inside an application, such as the comments under each dish, should be flagged. She can read the recipe alongside Anthropic's content moderation guide, which discusses when Claude suits the job and advises creating examples of acceptable and unacceptable content before developing a solution.